**Q: My understanding is that the `agent.spawn` hook in a Claude Code mod can block a workflow agent but can't change anything about it. Still true?**

A: That describes the earlier behavior. Before Claude Code 2.1.300, the `agent.spawn` mod hook could only refuse workflow agents. Version 2.1.300 added support for rewriting two fields of a workflow agent in that hook: its `prompt` and its `model`. A mod that previously had refusal as its only way to intervene can now change the prompt a workflow agent is given or the model it uses. The changelog names only `prompt` and `model` as the rewritable fields.